A workflow run is the background execution of an agent-written script under dynamic workflows (beta) on a self-hosted Claude Managed Agents server. With default settings, one run can start 1,000 agents and can last about a day. To limit the cost, have your clients set a session budget on every session whose agent has workflows. The budget's amount is given in cents, so "500" means $5.